**New commits after submission**

Devin submitted his recipe-scaling plugin to the Claude plugin directory a while ago. Today he pushed a fix for a unit conversion bug, and he wonders whether the new code will be examined or whether the first check covered him for good.

It will be examined. After a plugin is submitted, a scan runs on each new commit that the directory picks up from the branch or tag that it follows. The scan does two jobs: it checks the plugin's files again, and it runs a security scan.

To see the outcome, Devin opens the plugin's page in the developer portal at claude.ai/directory/manage, where scan results appear. That location differs from validation, the check started with the **Validate** button, which shows its report in the submission form.